**Does a successful session create mean my sandbox container exists?**

Claude Managed Agents, TypeScript SDK. `client.beta.sessions.create` returned a session, so my dashboard marks the job "running". Is that label accurate?

**Answer:** Not if you left out `initial_events`, the events that seed a session when it is created. Without them, the create call only registers the session. No work begins, and the sandbox, meaning the container where the agent's tools execute, is not provisioned yet. It comes up later, at the point when the session first needs it. A label such as "registered" describes that state correctly. What a successful create does tell you is that the attached resources were resolved, since a bad `file_id` or an unreachable repository would have surfaced on that call.